Members of a gym chain like the workout plans that its Claude-powered coach writes, but two complaints have arrived. Finance says the feature costs too much, and members say they wait too long between asking and seeing a plan. The developer fears that any fix will make the plans worse without anyone noticing.

He already has an eval from `/claude-api build-eval`: input examples, a runner, a grader and a baseline score. The claude-api skill has one workflow for each complaint:

```
/claude-api cost-optimize
/claude-api latency-optimize
```

`/claude-api cost-optimize` is for cutting spend while quality holds, which answers finance. `/claude-api latency-optimize` is for cutting response time while quality holds, which answers the members. The eval supplies the measure of quality in both cases. Neither goal is a higher score; hill-climbing on the eval is the purpose of `/claude-api hillclimb`.